**Q: When I ask Claude to remember a coworker using the productivity plugin, it only needs the full name and job title, right? Nicknames seem like clutter.**

That is mistaken. The memory-management skill in Anthropic's productivity plugin tells Claude to capture nicknames and calls them "critical for decoding", since requests may refer to people by short names. Its sample glossary maps both "Todd" and "T" to a fictional Todd Martinez.

Remembering a person involves three things under the skill. Claude creates or updates a profile at `memory/people/{name}.md`. It adds the person to Key People in `CLAUDE.md`, the working-memory file, if the person is important. It also records the nicknames that the person goes by.